**I keep seeing Benchling pop up in the Claude marketplace. How does it describe itself there? I assumed it was pitched as a general-purpose AI assistant.**

That assumption is mistaken. Benchling's listing in the Claude marketplace pitches it as a science platform, calling Benchling "the leading R&D platform built for AI-first science." It also calls Benchling's scientific AI "best-in-class" and says the Benchling connector brings that AI directly into Claude. Both phrases are the listing's own claims about the product, and the listing gives no measurements to support them. Far from presenting Benchling as a general assistant, the listing contrasts it with general AI tools, claiming a domain depth that those tools "can't match."